A mid-sized agency has put everyone into one Claude group, and the finance officer now estimates each program's usage by hand in a spreadsheet. Two program directors also want different settings for their staff.

Claude for Government lets an agency run as a single organization or create one for each bureau, office or program. An organization is a group of users who share a pool of seats and a set of policies. More organizations are worth creating when the agency needs any of these:

- Separate billing accounts, so that one group's usage never draws down another group's balance.
- Separate usage reporting for each bureau or program.
- Different product settings, seat tiers or access rules for different parts of the agency.

This agency has the second and third needs, so an organization for each program fits.